Planning a quarter's worth of reanalysis, a translational research analyst has three public datasets: one of gene expression, one ATAC-seq study and one whole-genome study. He wants to know which of them a tool can set up for him end to end.

All three fall in the fully supported group of the nextflow-development skill in Anthropic's bio-research plugin. The skill auto-detects an nf-core pipeline from a study's library strategy, the kind of sequencing the data came from. Full support means configs, samplesheet generation and documentation, and three pipelines have it. RNA-Seq data goes to nf-core/rnaseq, ATAC-seq data goes to nf-core/atacseq, and WGS/WXS data goes to nf-core/sarek. For other library strategies, such as ChIP-seq, the skill suggests a pipeline but leaves the setup to be done manually.